**Q: New here. What does "Draining" next to our bucket in the Claude Console mean, and what am I supposed to do about it?**

With Enterprise Frontier Safeguards (EFS, in beta), a customer-owned Amazon S3 bucket shows **Draining** under **Storage destinations** once the last workspace using it has been taken off. For as long as you see that status, keep the bucket and keep Anthropic's access to it.

The status won't expire by itself. When you're retiring the bucket, deleting the storage destination ends it. Selecting the bucket for a workspace again also ends it.

Claude Platform on AWS is the exception: a storage destination that a workspace has used can't be deleted there, so the bucket remains **Draining**. Plan on retaining both the bucket and Anthropic's access.